Priya manages purchasing for a craft store and once ordered a slow-selling yarn while an earlier shipment was still on a truck. She wants to avoid a repeat, and she wants to see what each suggestion costs before agreeing to it.

Three rules in the inventory-planner skill of Anthropic's Small Business plugin cover her case. First, Claude is told never to size a reorder without subtracting inbound stock, the units already ordered and on their way; the skill says double-ordering a slow item is how a business ends up with three years of it. Second, Claude rounds to the vendor's pack size and says which direction it rounded, so a need for 50 skeins sold in dozens is reported as rounded down to 48 or up to 60. Third, every recommendation shows its dollar cost, because the owner is deciding about cash, not units.